**Q: My understanding is that the Open Targets Platform, the one behind the Claude connector, scores links between targets and diseases using public data. Have I got that right?**

Yes, that matches how the Open Targets listing in the Claude marketplace describes it. According to the listing, the Open Targets Platform integrates publicly available datasets in order to build target-disease associations and to score them. The listing calls the platform "a comprehensive tool" and gives its purpose as supporting the systematic identification and prioritisation of potential therapeutic drug targets. The word "potential" belongs to the claim: the targets in question are candidates to be found and ranked. The Open Targets connector gives Claude an interface to the platform's data and analyses.